**Q: My team keeps putting off a rewrite because of the cost. What did Anthropic's redesign of its test selection service cost, and what was the tradeoff?**

In engineering time, the project took a single engineer three weeks. Sachin Malhotra, reporting this in September 2026, estimated that a year earlier it would have been closer to a quarter. The test selection service decides which tests run on each change at Anthropic, and the redesign replaced a singleton (one instance doing the work) with a distributed architecture of stateless workers and an in-memory data store. Malhotra said the distributed version is more expensive to run, but much easier to scale and to memory profile than the shaky singleton it replaced.